**Insert or upsert when syncing Safety Cases into our database?**

*I figured `updated_at[gte]` guarantees I only get records I haven't stored.*

Upsert, keyed on `id`. The filter gives no such guarantee in the Safety Cases API, the beta part of Claude Platform's Compliance API that lists Safety Cases from Anthropic. Repeats come from two behaviors. The API also returns Safety Cases slightly older than the time you send, so consecutive runs can overlap. It also returns a Safety Case again when it closes or gets a Safety Notice, which is a message from Anthropic about it.

When `rvc_01Hq3Zt8KpWv5NcR2yLbXs7D` arrives a second time, for example with `status.type` now `closed`, update your existing copy with the new object instead of adding another row.